**Q: How elaborate is the starting prompt in the Claude Academy Vertex AI eval lesson? Long list of rules?**

No, it is two lines. In the course "Claude with Google Cloud's Vertex AI", the first version of the prompt being evaluated, labeled Prompt v1, is a Python f-string template:

```python
prompt = f"""
Please provide a solution to the following task:
{task}
"""
```

The `{task}` placeholder is filled in from each entry of the evaluation dataset, which is the list of test inputs. One entry might supply "Create a Python function to extract the AWS account ID from an ARN". The goal for this prompt is clean Python, JSON or regex output for AWS use cases, and the evaluation workflow is there to show how well this initial template performs.